A changed file can be missing from Claude Code's changes pane because of permission rules. One covered by a `Read` deny rule is omitted and tallied as read-denied, while one whose rules can't be checked is omitted and tallied as not shown. The built-in panel behaves the same way. The pane's ask button, which adds a file's hunks to the next prompt, works for files of the repository on display and reports that a file can't be attached when it may lie elsewhere. The diff mod, the plugin behind `/diff`, applies these limits.